**Thirty days of retention as the default condition**

Thirty days is the data retention period that certain Claude models require on Amazon Bedrock. The exception is a customer who qualifies for zero data retention, which is a question to put to the account team. Without confirmation from Anthropic or AWS, Claude Opus 5.6 works only when Bedrock is in a mode that retains both prompts and responses, for instance `aws_review`. The models that carry this requirement, Claude Opus 5.6 among them, are called Covered Models.